Credentials given to a coding agent should expire quickly and cover only the task or job at hand rather than everything the developer can reach. The reason is twofold: whatever the agent can read may leak, a GitHub token or long-lived AWS access key included, and whatever it can do may be misused if it is compromised or overeager. Anthropic gives this warning under "Leaked credentials and privilege abuse" in its November 23, 2026 article "The enterprise guide to securing coding agents."